A documentary producer has half an idea for a series and no clear question to ask about it yet. He wonders whether an AI assistant is meant only for people who already know what they need.

Anthropic addressed this in a November 20, 2025 article about the Claude apps, where it described Claude as a "thinking partner." By that term it meant that Claude "isn't just answering questions but staying with you through the messy process of thinking and building." Anthropic's reasoning was that a person's best work doesn't happen all at once: it starts as a rough idea, then takes shape through conversation, iteration and building. On that account, the producer can bring the unfinished idea to Claude as it stands, talk it through, revise it over several rounds, and then build from it.